A travel planner written in Swift can receive a city and a number of days as struct properties. The beta Claude for Foundation Models package delivers them through structured outputs, provided the chosen model has that capability. Every compiled-in model constant does. Otherwise there is no quiet degradation: the call throws `LanguageModelError.unsupportedGenerationGuide`. Describe the properties with `@Guide`, mark the struct `@Generable`, and name it in `generating:`.

```swift
@Generable
struct Trip {
  @Guide(description: "Destination city") var destination: String
  @Guide(description: "Length in days") var days: Int
}

let response = try await session.respond(to: "Plan a trip to Tokyo.", generating: Trip.self)
print(response.content.days)
```